**How MCP tunnel releases in Claude Enterprise are identified and supported**

The tunnel stack, the software you deploy to run an MCP tunnel in Claude Enterprise, ships in releases, and each release is listed under the version of its Helm chart. A release called 3.0.0 is therefore the one whose chart version is `3.0.0`, even though the images inside it carry version numbers of their own.

There are two ways to deploy the stack: with Helm on Kubernetes, or with Docker Compose on a Linux host. The way you find your release depends on which one you used. For an install made with `helm`, this command shows the chart version:

```bash
helm list -n mcp-tunnel
```

A Docker Compose deployment is identified differently. Open the `.env` file in the deployment directory, read the image digests there, and find the release that lists those digests.

Once you know the release, you can tell whether it is supported. Anthropic supports Helm chart 3.0.0 and later, and that support extends to the images belonging to those releases. The minimum can rise, but Anthropic gives notice before raising it.

Release 3.0.0 came out on December 15, 2026. It is the first published release of Helm chart 3, and it is also the first published release of the reference Docker Compose file. It sits exactly at the supported minimum, so a Helm install that reports chart `3.0.0` and a Docker Compose deployment whose digests match the 3.0.0 images are both on a supported release.